**Controlling tools, telemetry, and folders when Claude Code runs remotely**

An organization that governs local Code sessions in Claude Desktop can use the same keys for sessions over SSH, because they are delivered to the remote host. Built-in tools and permission modes are covered by `disabledBuiltinTools`, `builtinToolPolicy`, `autoModeEnabled`, and `disableBypassPermissionsMode`. For telemetry, the host receives `disableEssentialTelemetry` and `disableNonessentialTelemetry`. Folder access comes from `allowedWorkspaceFolders` and `blockReadsOutsideWorkingDirectories`, a pair that the host itself evaluates. Claude Code managed settings already present on the host take precedence over this policy.